Step 3 of the earnings-preview skill, in Anthropic's anthropics/financial-services repository, is Scenario Analysis. Claude builds three scenarios with stock price implications, labeled Bull, Base and Bear, in a table whose columns are Scenario, Revenue, EPS (earnings per share), Key Driver and Stock Reaction. Each scenario also gets three supporting points: what would need to happen operationally, what management commentary would signal it, and historical context on how the stock has moved on similar prints, meaning similar earnings reports.